Comparing Claude API configurations fairly requires that all of them receive exactly the same requests. Collect roughly 20-30 real ones from production logs, or write them by hand, and freeze the set. Multiply the number of inputs by the number of configurations and by the baseline cost per task to estimate the bill in advance, remembering that sweeping effort involves multiple settings with multiple trials apiece. The result is a minimal eval, the least expensive way to clear a tradeoff lever (a change that exchanges cost for intelligence).